A spreadsheet inherited from a departed teammate leaves Priya, a DevOps contractor, with a column of unlabeled Anthropic identifiers. Some begin with `svac_` and some with `fdrl_`. She needs to know which ones she can use to look up the rules that admit outside identities.

The prefix settles it. In the Claude API, the ID of a federation rule (an authorization rule binding an external OIDC identity to Anthropic) starts with `fdrl_`, as in `fdrl_01SDCCSbTxrXDpWc1phhtcfK`. The beta Get Federation Rule endpoint takes that ID in the URL path, as the string parameter `federation_rule_id`:

```
GET /v1/organizations/federation_rules/fdrl_01SDCCSbTxrXDpWc1phhtcfK
```

The `svac_` prefix shows up in a different place: in the endpoint's example response, it begins the `service_account_id` of the rule's target. To run each lookup, Priya needs an OAuth access token with the `org:admin` scope, because Admin API keys are not accepted here.